**Waiting on ServerToolUseBlock and missing my tool's calls**

Since code execution is the caller, I figured calls to my `AllowedCallers` tool would show up as `ServerToolUseBlock` in Go. My handler never fires.

**Answer:** Match on `ToolUseBlock` instead. With programmatic tool calling in the Anthropic Go SDK, a pending call to a tool that sets `AllowedCallers` (for example `[]string{"code_execution_20260120"}`) comes back in the response as a `ToolUseBlock`.

```go
for _, block := range response.Content {
    switch block.AsAny().(type) {
    case anthropic.ToolUseBlock:
        // pending call: run your tool
    }
}
```

Two rules govern the request that answers it. It must pass the container id as `anthropic.MessageCreateParamsContainerUnion{OfString: anthropic.String(id)}`, or the Claude API rejects it, and its user message may contain only `tool_result` blocks.